**Compliance API sessions: what left beta and what entered it**

Compliance API session endpoints changed in two ways on August 26, 2026. For Cowork and Claude Code sessions, they came out of beta. Separately, the local session endpoints, which cover sessions on users' machines, started returning transcripts of Claude Science sessions and of Claude for Microsoft 365 sessions in Excel, PowerPoint, Word, and Outlook. That addition was in beta for Claude Enterprise organizations and used the existing Compliance Access Key with the `read:compliance_user_data` scope.